# Design note: storing and replaying Claude Haiku 5.5 conversations

This note covers a conversation store for an application that sends Claude Haiku 5.5's `thinking` blocks back to the Claude API. Thinking blocks are the content blocks that a response includes when the model thinks.

**History is append-only.** Editing an earlier turn invalidates thinking blocks on Claude Haiku 5.5, which is a breaking change from Claude Haiku 4.5. Because the application returns those blocks, the store adds new turns to the end and never rewrites the ones already recorded.

**Each conversation records its account.** A Claude Haiku 5.5 thinking block is usable only in the account that generated it or in an account linked to that one. If a replay job would otherwise run stored conversations through a different account, it sends each one through the account that produced it.

**Input size grows with every turn.** Claude Haiku 4.5 retained only the most recent turn's thinking blocks. Claude Haiku 5.5 holds on to the blocks from all earlier assistant turns and counts them as input tokens. Long conversations thus become larger than the model's newer tokenizer would account for by itself. When older blocks need to go, the feature for removing them is thinking block clearing.

**Readable thinking is opt-in.** Claude Haiku 5.5 leaves thinking text out unless asked. If the conversation viewer should show a summary of the model's thinking, requests must set `thinking.display` to `"summarized"`.